**Worked example: two scheduled weeks of marketing-monday**

Suppose a shop owner using Anthropic's Small Business plugin has agreed to a weekly run of marketing-monday, the skill that produces a growth briefing, and keeps the default output format.

*A quiet week.* The scheduled run compares its findings with the previous run, and little has moved. The skill tells Claude not to pad the brief, so "Nothing material changed" is an acceptable report. Saying so protects the credibility of a later week when something does happen. The run then rolls the baseline forward, so this week becomes the reference for the next. The skill's reason is that change only means anything against a baseline.

*A busy week.* Now the list of customers who have gone quiet is longer, and a competitor has opened a new location. Listing growth, reviews and competitors one after another with no connective sentence would fail the skill's standard, which demands one merged brief and not three reports stapled together. Claude is meant to link the findings, here as churn with a named cause. Suppose four or five responses seem worthwhile. The brief still ends with three actions, because four is, in the skill's phrase, "a to-do list nobody works."

*What the owner sees.* Alongside the chat summary comes the default visual artifact, a one-page HTML brief in the house style. Growth stat tiles carry the headline numbers, and a sentiment-themes panel shows verbatim customer quotes. The competitor-changes list dates the new location and labels each item as observed or inferred. The three-actions panel comes last. This page adds to the chat summary and is never the only copy of the brief.